If one interceptor must have the final say over a Claude response before the Anthropic SDK takes it back, register that interceptor first. The SDK nests its middleware, so the earliest one registered is the outer layer: its "before" code starts the chain and its "after" code ends it. In Go, `option.WithMiddleware(first, second)` with a logger as `first` and a timer as `second` runs the logger's "before" code, the timer's "before" code, the timer's "after" code, and finally the logger's "after" code. Java follows the same rule with `.addInterceptor(first).addInterceptor(second)`.